**Runbook: retiring a project's environment, vault and webhook**

This runbook covers IAM permissions for shutting down a project on Claude Platform on AWS. One cleanup role removes the resources, and the project's former application role loses its ability to write to these routes. All actions carry the prefix `aws-external-anthropic:`.

**1. Decide between archive and delete.** Environments and vaults offer both operations as distinct actions. Webhooks have a delete action and no archive action.

| Resource | Archive | Delete |
| --- | --- | --- |
| Environment | `ArchiveEnvironment`, `POST /v1/environments/{id}/archive` | `DeleteEnvironment`, `DELETE /v1/environments/{id}` |
| Vault | `ArchiveVault`, `POST /v1/vaults/{id}/archive` | `DeleteVault`, `DELETE /v1/vaults/{id}` |
| Webhook | none | `DeleteWebhook`, `DELETE /v1/webhooks/{id}` |

**2. Grant the cleanup role the actions you chose.** Add `ListWebhooks` (`GET /v1/webhooks`) and `GetWebhook` if it must identify the right webhook first.

**3. Deny every write action to the application role by name.** A `Delete*` deny is insufficient, since it leaves `ArchiveEnvironment` allowed.

```text
/v1/environments  CreateEnvironment UpdateEnvironment ArchiveEnvironment
                  DeleteEnvironment ProcessEnvironmentWork
/v1/vaults        CreateVault UpdateVault ArchiveVault DeleteVault
/v1/webhooks      CreateWebhook UpdateWebhook DeleteWebhook RotateWebhookSecret
```

**4. Check the counts.** Environments need five names, vaults four and webhooks four. The create actions map to `POST /v1/environments`, `POST /v1/vaults` and `POST /v1/webhooks`. The update actions map to a `POST` on the resource's `{id}` route, and `UpdateVault` additionally covers writes to individual credentials, so leaving it out keeps those credential routes open.